**`/cold-start-interview --redo <section>`**

`/cold-start-interview --redo <section>` is a command offered in the closing note of the cold-start-interview skill, from the product-legal plugin in Anthropic's claude-for-legal repository. It re-interviews the user on a single part of the practice profile, the configuration file produced during setup, instead of repeating the whole interview.

```
/cold-start-interview --redo <section>
```

The same line of the note gives an alternative: edit the config file directly. For this plugin, that file is `~/.claude/plugins/config/claude-for-legal/product-legal/CLAUDE.md`.